While trimming a shared HTTP wrapper, a backend developer named Aisha finds two Anthropic headers attached to the call that reads her company's default Claude Code configuration. She wonders whether either one can be dropped.

For `GET /v1/organizations/claude_code/managed_settings/rbac_group_default`, the two headers have different standing. `anthropic-version` is an optional string, with a value such as `2026-10-21`. `anthropic-beta` is an array of AnthropicBeta values and is required: it must include `ce-claude-code-managed-settings-2026-10-06`, and a request without that value returns `404`.

```bash
-H 'anthropic-version: 2026-10-21' \
-H 'anthropic-beta: ce-claude-code-managed-settings-2026-10-06'
```

Aisha's wrapper may therefore omit the first line for this endpoint but has to keep the second. The endpoint belongs to the Claude Code Managed Settings API, which is in beta and limited to Claude Enterprise organizations.